A personal trainer asked Claude for a workout log and got an attractive one, but it only shows what he enters. He wants it to look at the week's sessions and comment on them, and he can't work out how to phrase the request without technical vocabulary.

Two plain phrases do it: ask Claude to "embed AI in the app" or to "have the app call Claude". They apply to artifacts, the interactive apps Claude builds in conversation, which can call Claude directly. Either wording tells Claude that the tool should reason about its contents and not merely display them. The trainer could write, "Embed AI in the app so it reads my logged sessions and writes a short note about my week."